**Runbook: pausing model calls for a role on Claude Platform on AWS**

Use this procedure when an IAM role must stop calling models for a while, such as during a runaway job.

**Step 1: Identify the attached managed policy.**
`AnthropicInferenceAccess` is the narrowest one that permits inference, and it permits both kinds. It lists `CreateInference` for synchronous requests and `CreateBatchInference` for batches, together with `CancelBatchInference`, `DeleteBatchInference`, `CountTokens`, `CallWithBearerToken`, `Get*` and `List*`. `AnthropicLimitedAccess` contains all of that, then adds conditional `AssumeConsole` and every Claude Managed Agents action: agents, sessions, environments, vaults, memory stores, webhooks and self-hosted environment work.

**Step 2: Deny both creation actions.**

```json
{
  "Version": "2012-10-17",
  "Statement": [
    {
      "Effect": "Deny",
      "Action": [
        "aws-external-anthropic:CreateInference",
        "aws-external-anthropic:CreateBatchInference"
      ],
      "Resource": "*"
    }
  ]
}
```

Keep both lines. IAM treats these as distinct actions, so a role that is denied only `CreateInference` can still submit batches, and a role that is denied only `CreateBatchInference` can still call `POST /v1/messages`.

**Step 3: Record what the role could never do.**
When the role has `AnthropicInferenceAccess` alone, several write capabilities were absent from the start. The policy excludes creating or deleting files, managing skills, managing user profiles, mutating workspaces, managing encryption keys and managing telemetry destinations. It also excludes each Claude Managed Agents write action: create, update, archive, delete, process and rotate.

**Step 4: Record what remains.**
The statement above names two actions. The `Get*` and `List*` wildcards of either managed policy stay in effect.